Debugging a laundromat's machine-status bot from a bare container, an engineer wants to see Claude's raw HTTP reply from Amazon Bedrock with no library in between.

cURL can call the InvokeModel API on the `bedrock-runtime` endpoint directly:

```bash
curl https://bedrock-runtime.us-west-2.amazonaws.com/model/global.anthropic.claude-opus-5-6/invoke \
  --aws-sigv4 "aws:amz:us-west-2:bedrock" \
  -u "$AWS_ACCESS_KEY_ID:$AWS_SECRET_ACCESS_KEY" \
  -H "x-amz-security-token: $AWS_SESSION_TOKEN" \
  -H "content-type: application/json" \
  -d '{
    "anthropic_version": "bedrock-2023-05-31",
    "max_tokens": 1024,
    "messages": [{"role": "user", "content": "Hello, world"}]
  }'
```

The model ID belongs in the URL path, between `/model/` and `/invoke`, and its `global.` prefix picks Bedrock's dynamically routed global endpoint. The JSON body holds `anthropic_version`, `max_tokens` and `messages`.

Three pieces handle authentication. The `--aws-sigv4` option takes `aws:amz:us-west-2:bedrock`, `-u` passes the access key ID and secret access key joined by a colon, and the `x-amz-security-token` header carries the session token. All three environment variables must be set first.